**Q: My Claude connector says "Authorization with the MCP server failed" and the token request shows AADSTS9010010. We use Entra ID. What does that code mean?**

Microsoft Entra ID is refusing the `resource` value that Claude includes in its OAuth token request. Claude uses that parameter to name the server the token is meant for, and Entra returns `AADSTS9010010` when the value matches none of the Application ID URIs registered on your app. The same failure sometimes appears as `invalid_target`. It is one of several causes behind Claude's "Authorization with the MCP server failed" message, and it applies when Entra is your authorization server. The fix is to register your MCP server URL as an Application ID URI on the app registration that represents your protected API.